Compliance mechanics is the third check in the go/no-go reference of the grant-rfp-writer skill in Anthropic's Small Business plugin. The reference says these items are not disqualifying in themselves but decide whether the deadline is reachable. They are the submission deadline, with its time zone and the working days left; portal registration; format constraints; required forms and their signatures; the question deadline; and any pre-bid conference or site visit. The question deadline usually falls well before submission and is the only chance to resolve an ambiguity. A conference or visit is sometimes mandatory, and missing it disqualifies.